Every time Helen, a solo corporate lawyer, returns to an acquisition review, she re-attaches her request list and memo template and re-explains the deal. New seller documents keep arriving, so this happens often.

In Claude Cowork she can set a working folder and save it as a project. First she puts the diligence request list and her summary template in one folder on her machine, for example `Deals / Project-Silvern` holding `diligence-request-list.docx` and `diligence-summary-template.docx`. Then, in the Claude desktop app, she chooses Add folder and selects it. Saving it as a project keeps the request list, instructions, and memory attached as new documents land in the data room. Claude reads from the connected data room and writes the document index and diligence summary back to that folder.